"The soil analysis came back ten minutes ago, so why did nobody tell me?" a grower asks a farm-advice app. The app had two long jobs going, a soil analysis and a satellite image fetch, and showed nothing until both were done.

With async tools on the Claude Messages API, the application marks a slow call `status: "running"` and sends its result later. Claude can report on the soil result and then call the `wait` tool for the images. That ordering makes the report text before a tool call, which on some models comes back as a `thinking` block, empty at the default `thinking.display`.

An application that has to show such a report gives Claude a tool that sends the user a message. Anthropic's sample is called `send_to_user` and isn't specific to one model. The tool makes delivery more likely, though Claude can still write text and then call `wait`.